A request to auto-fix a GitHub pull request from Claude Code fails when PR Steward has that pull request under watch already. Auto-fix is the option on a cloud session that watches a pull request, and it can't take on one that PR Steward holds. At claude.ai/code, the failed request is reported with these words: `PR Steward is already watching this PR.`